**Questions new users ask about Claude vision**

*Is image input a beta feature?*
No. Vision, the capability that lets Claude take images as input, has stable status.

*Do I need to write code to use it?*
Code is only one of three routes. In claude.ai, you can attach a picture the way you attach any file, or drag it into the chat window. In the Playground, part of the Claude Console, you can add images to any **User** message block. Applications send images in an API request.

*Which models accept images?*

- Fable: `claude-fable-5-2`, `claude-fable-5-1`, `claude-fable-5`
- Mythos: `claude-mythos-5-2`, `claude-mythos-5-1`, `claude-mythos-5`, `claude-mythos-preview`
- Opus: `claude-opus-5-6`, `claude-opus-5-5`, `claude-opus-5`, `claude-opus-4-8`, `claude-opus-4-7`, `claude-opus-4-6`, `claude-opus-4-5-20251101`
- Sonnet: `claude-sonnet-5-6`, `claude-sonnet-5-5`, `claude-sonnet-5`, `claude-sonnet-4-6`
- Haiku: `claude-haiku-5-5`, `claude-haiku-4-5-20251001`

*Which platforms offer it?*
Vision is stable on seven: the Claude API, Claude Platform on AWS, Microsoft Foundry, Claude Models on Google Cloud (Anthropic managed), Claude Models on Google Cloud (Google managed), Amazon Bedrock and Amazon Bedrock (bedrock-runtime). The last three come with restrictions. They take images only as base64, meaning the image encoded as a string inside the request body, and their request size limits are lower.

*Should the picture or the question go first?*
The picture. The models above, `claude-opus-5-6` among them, give their best results when images precede the text, in the same way that a long document placed ahead of the query improves a text prompt. This is a preference and not a requirement: an image that follows the text, or sits between pieces of text, still performs well.